If your company hasn't yet accepted the Platform Zero Data Retention terms, requests that shouldn't get zero data retention (ZDR) may be able to stay in the Google Cloud project they already use, even though it's linked. The cost is that every part of that project has to satisfy the 30-day retention requirement of the Claude models it uses. On Claude Models on Google Cloud (Google managed), you arrange this by asking your Anthropic account team to keep ZDR off that project, and you hold your acceptance until they confirm.